**Q: My company pays for everything through AWS and controls access with IAM. Is there a way to use the Claude API like that and still get Managed Agents and the Files API?**

Yes, that is Claude Platform on AWS, launched May 11, 2026. It makes the Claude API available through AWS while running on infrastructure that Anthropic manages. Charges go through AWS billing, and requests authenticate with IAM.

Its native AWS endpoints cover the features you named and several more:

- the full Messages API
- the Files API
- the Message Batches API
- Claude Managed Agents
- Agent Skills
- code execution
- tool use

Keep it separate in your mind from Claude in Amazon Bedrock, a different offering that runs on AWS-managed infrastructure. With Claude Platform on AWS, Anthropic operates the infrastructure and AWS supplies the access path, the bill and the authentication.